The JSON parser in a hotel booking company's audit tool throws an error on one response, although the request succeeded. The tool had asked for the latest signed state of the access record.

The response was never JSON. A checkpoint from the Access Transparency transparency log (beta, Claude Platform Compliance API) is `text/plain` in the C2SP signed note format. These values are illustrative:

```text
axt.anthropic.com/25f6429a-3293-49bf-afed-cb312911554b
1207
C6C4HzGRqDNlbu54LWCvpDX0NcB5DRTmLcjM4u5vWUI=

— axt.anthropic.com/25f6429a-3293-49bf-afed-cb312911554b q83vATBFAiEAvL8m…(base64)…
```

The first body line is the origin, `axt.anthropic.com/<organization UUID>`. The second is the tree size in decimal, and the third is the root hash in base64. A blank line follows the body. Each key that signed the checkpoint then contributes one signature line, which opens with an em dash (U+2014), names the origin and closes with a base64 value. The developer replaces the JSON call with line-based parsing that accepts several signature lines.